**I assumed declared tools stay hidden until I send `tool_addition`, but Claude had access from turn one. How do I hold a tool back?**

The default is the reverse: every tool declared in `tools` is offered from the start of the conversation. To withhold one, declare it with `defer_loading: true`. It stays withheld until a `tool_addition` block in a `role: "system"` message surfaces it:

```json
{"type": "tool_addition", "tool": {"type": "tool_reference", "name": "get_weather"}}
```

The same block also re-offers a tool that an earlier `tool_removal` block withdrew. These mid-conversation tool changes in the Claude Messages API are in beta on models that support mid-conversation system messages, such as `claude-opus-5-6`, and need the `inline-tools-2026-09-15` or `mid-conversation-tool-changes-2026-07-01` header.